A wedding-planning app's engineer tested the Idira endpoints from a logged-in work laptop and saw them respond. That says little about whether Anthropic, an outsider with no login, can get the public keys it needs.

For Workload Identity Federation with Idira Secure Workload Access (SWA), run the test from outside your network and send no credentials. Request the OpenID Connect (OIDC) discovery document at the trust domain's `oidc_discovery_url`, for example:

```bash
curl -sS "https://acme.secretsmgr.cyberark.cloud/api/swa/trust-domains/prod.example.com/.well-known/openid-configuration"
```

Two checks follow. The `issuer` field must be an exact match for your issuer URL, which is the discovery URL without `/.well-known/openid-configuration`. Next, request the address given in `jwks_uri` and confirm that `keys` has at least one entry. Together they confirm that Anthropic can fetch the trust domain's public keys.